A paralegal has assembled a data-subject access response as several PDFs, and the partner wants it out this afternoon. He would like one final step between finishing the bundle and pressing send.

The Omitly plugin for Claude includes omitly-pre-send for this moment. Its listing describes it as the "Last step before a PDF leaves the firm". It is meant for when the user is about to send, serve, produce, file, share or send for signature one or more PDFs, and a data-subject access response is one of the examples given. The PDFs can be local files or attached ones, so the paralegal's bundle fits either way, and it can hold more than one document.

To get omitly-pre-send, he adds Omitly to Claude from claude.com/marketplace/plugins/omitly. The listing describes the plugin as free on-device PDF tools and states that the user's PDFs never leave their machine.